**Can my report merge `slack_default` and `default` into one "Default" label for Claude Tag setting sources?**

Keep them apart, since they describe different situations. In a Claude Tag API channel read with inherited values (beta, Claude Enterprise organizations only), `sources` names where each setting comes from. `slack_default` points to your Slack defaults, the organization-wide values set in claude.ai, so your organization chose that value. `default` means the channel, the workspace and the Slack defaults all leave the setting unset, and the built-in value applies.

```json
"instructions": [{ "type": "slack_default" }],
"guest_policy": { "type": "default" }
```

In this excerpt the organization wrote the instructions, while the guest policy is simply the built-in one.